Among its uses, `--debug` is the way to check which headers an `ant` CLI command really sends to the Claude API. The trace on stderr includes the beta header that `beta:` commands add and any headers set through `ANTHROPIC_CUSTOM_HEADERS`. That variable needs the latest version of `ant` and takes one `Name: value` header on each line. The CLI ignores it on Claude Models on Google Cloud (Anthropic managed).

```bash
ANTHROPIC_CUSTOM_HEADERS="X-Team: docs
X-Environment: staging" ant --debug models list
```